**Q: Our router sends requests to many different Claude models. Can we hardcode one advisor tool definition that's a valid pairing for all of them?**

Yes, if the advisor is Claude Mythos 5.2 (`claude-mythos-5-2`) or Claude Fable 5.2 (`claude-fable-5-2`). In the Claude API's advisor tool (beta), the model your router picks is the executor, and only those two advisors are accepted by every executor in the compatibility list. In Python:

```python
tools = [
    {
        "type": "advisor_20260301",
        "name": "advisor",
        "model": "claude-fable-5-2",
    }
]
```

Any other advisor fails somewhere. Claude Opus 5.6, for instance, can't advise Fable or Mythos executors at 5.1 or 5.2, and such a request returns a `400 invalid_request_error`.